`capabilities.server_tools.code_execution.supported` and `capabilities.code_execution` look alike in Claude's Models API but answer separate questions. The nested `server_tools` value says whether the model accepts the code execution tool. The top-level value says whether code running inside that tool can call the request's other tools, as happens in programmatic tool calling. For a check of tool support ahead of a request, read `capabilities.server_tools.code_execution.supported` and leave the top-level field aside.